**The method behind "Comparing effort levels"**

Anthropic's "Comparing effort levels" example for Claude Platform runs a simple test. It takes one prompt, sends it at every effort level, and sets the results side by side on two measures: tokens and time. The prompt stays identical from run to run, so the effort level is what differs between the requests. The example belongs to the set of thinking examples, which each show a sample and its result.